When a subpoena, lien notice, agency letter or contract arrives in a small business owner's inbox, it is a legal or regulatory item. A bid due date, tax notice, insurance renewal or permit is a hard deadline. A promise the owner made earlier that has now come due is a commitment to keep. All three kinds of email are routed to the same place: the "Needs you" bucket, reserved for things the owner must personally do, under the triage rules of the inbox-manager skill in Anthropic's Small Business plugin.